Devon, a freelance developer, builds voice assistants for several clients. He is wondering whether a chat-based workflow goes beyond making a new assistant, and whether it also touches drafts, tests, deployments and cleanup.

The tool list of the ElevenLabs plugin for Claude, shown on its Claude marketplace listing, gives him the answer. The plugin connects Claude to an ElevenLabs workspace for building with ElevenAgents, and among its tools for creating and managing agents are:

```
agents_create
agents_delete
agents_create_branch
agents_create_draft
agents_delete_draft
agents_create_deployment
agents_create_test
agents_create_tool
```

Going by the names, agents themselves can be created and deleted, drafts likewise have both a create and a delete tool, and there are creation tools for branches, deployments, tests and tools. Devon needs to sign in with ElevenLabs before he can get started.